Mariana builds an invoicing agent whose instructions, served by a Model Context Protocol (MCP) server, say "pick the appropriate template from `templates/`". The agent has no way to see what that folder holds, so she tries `resources/list` and filters the output by prefix.

That workaround is a poor fit. `resources/list` enumerates the server's entire resource space rather than one subtree, and a server with a large, generated or unenumerable catalog may not implement a meaningful global listing at all.

SEP-2640, the MCP Skills Extension (a Final proposal created 2026-04-23), covers this case. It serves Agent Skills, which are directories of workflow instructions containing at least a `SKILL.md`, as MCP resources. Its optional method `resources/directory/read` lists one directory's direct children, so Mariana's client can ask about `skill://pdf-processing/templates` alone, provided the server has declared `directoryRead: true`.